**`--agent-proxy-url`**

The `--agent-proxy-url` flag gives a Claude Code self-hosted runner or orchestrator the address of the self-hosted Agent Proxy, which is in public beta. Its value has this form:

```text
--agent-proxy-url https://<proxy-host>:8443
```

Allow the hosts that sessions need before handing out the address, then set it on every runner and orchestrator. The environment variable `SELF_HOSTED_RUNNER_AGENT_PROXY_URL` can be set instead of the flag. Where an orchestrator starts runners, the `spawn-runner` hook receives the address in that variable and must set it on each runner it starts.